**Four questions that shape skill policy in Claude**

May employees write skills for themselves? May they pass a skill or plugin of their own making to a colleague? May they put it in the org library? And which groups see or automatically receive each plugin? The first three answers map to User-created skills, Skill sharing and Publishing, found on the Policy tab under Organization settings > Plugins & skills. The fourth is plugin group access. No single toggle covers them all; taken together they form the Claude organization's governance posture.